**Q: I'm fairly new to this. My tool is written in Python, and I'd like Claude Code to offer our plugin when it runs the tool. What do I add?**

Add a short check that prints a `<claude-code-hint />` tag to stderr when the `CLAUDECODE` environment variable is set:

```python
import os, sys

if os.environ.get("CLAUDECODE"):
    print(
        '<claude-code-hint v="1" type="plugin" value="example-cli@claude-plugins-official" />',
        file=sys.stderr,
    )
```

Change `example-cli` to the name your plugin has in the official marketplace. Every Claude Code version sets `CLAUDECODE` in commands it runs, and IDE extensions also set it in their integrated terminals. The plugin must be listed in `claude-plugins-official` or another marketplace with an official Anthropic name; `claude-community` doesn't qualify.